An operations manager's firm uses both Addepar and Orion Connect, and she wants to know what happens to the platform that holds both public and private positions. In the alts-brief skill of Anthropic's Claude for Financial Advisors plugin, Addepar serves Step 1 (the alts book) and Step 2 (the liquid book). When tools turn up for more than one liquid platform, Claude asks the advisor which is the book of record. While that question is open, Addepar's first read carries Step 1's fields only. If the advisor names Addepar, its Step 2 fields go in a second read to it. If the advisor names Orion Connect, Addepar is not read for Step 2, like any liquid platform left unnamed. It still gets its Step 1 read, and its Sources entry gives that read's status and says its liquid book wasn't read.